The legal operations lead at a logistics company keeps signed agreements in one system, filed documents in a second, and case records in a third. He is tired of watching lawyers copy text out of each one to ask an AI about it. According to Anthropic's Claude for legal teams page, plugins for legal data address this: they bring contract systems, document repositories, and matter data into Claude. The connection runs through the Model Context Protocol (MCP), which Anthropic describes as open. His three systems match the three kinds of data listed, with agreements in a contract system, filings in a document repository, and case records as matter data. Anthropic also names tools that Claude connects to, including iManage, NetDocuments, Ironclad, and Bloomberg Law.